A cost accountant spots that one quote assumes six hours of operator time on a mill but nine hours of the mill itself, because two people estimated them separately. She wants to know how the equipment charge should be tied to the operator charge.

The quote-build skill in Anthropic's Claude for Manufacturing plugin settles this in its machine and burden line. That line is machine time × a rate covering the machine's cost of ownership. The rate cites its source. The time cites its rung on the skill's hours ladder, which ranks where hours come from, and it uses the same setup and run hours that the labor line used. It is never a second estimate of them. Both lines therefore rest on one set of hours for each operation.